Whenever a player asks a board-game helper about a rule, its lookup function hands Claude an entire rulebook chapter. The developer wants to trim costs and isn't sure which text counts.

With tool use on the Claude API, the additional tokens come from three places:

* The `tools` parameter in requests, meaning tool names, descriptions, and schemas.
* `tool_use` content blocks, which are Claude's structured calls. They count in both requests and responses.
* `tool_result` content blocks, which carry the function's output back to Claude in requests.

The chapter travels in a `tool_result` block, so returning only the relevant paragraph sends fewer input tokens. The lookup's description and `input_schema` belong to `tools` and count as input too. Separately from these three, the API automatically includes a special system prompt that enables tool use, with its own token count.